**Q: Most of my data requests land in Teams or my inbox, and I'm forever copying them out and pasting answers back. Can Claude Cowork handle that round trip?**

It can, through the Microsoft 365 connector. Once that is connected, Claude Cowork can pull a stakeholder's data question from Teams or from email and write the answer back as a reply. Add it in Cowork under Customize → Connectors, where connectors link Cowork to your systems, and you control permissions and access. To run the query itself, use a data connector such as Databricks alongside it, which lets Cowork read the semantic layer and run SQL against the lakehouse.